The internal-investigation skill in Anthropic's employment-legal plugin (claude-for-legal repository) states limits on its own role. It does not make disciplinary decisions, since it supports the attorney's findings and not HR's action. It does not guarantee privilege, which depends on how the investigation is structured and not on how the memo is labeled. It does not process documents it cannot read; files in formats that cannot be parsed are flagged for manual review.